Mateo's property-management agent draws on two kinds of tools: dozens from a vendor's remote MCP server, and several he wrote himself in a custom SDK MCP server. He assumes on-demand loading covers only the vendor's tools, and he worries that the agent will also have to hunt before it can read a file.

Tool search in the Claude Agent SDK, which defers tool definitions until the agent searches for them, applies to all registered tools. It makes no difference whether a tool comes from a remote MCP server or a custom SDK MCP server, so Mateo's own tools are covered without extra configuration.

Core built-in tools such as Bash, Read and Edit are different: the SDK loads them upfront, so reading a file needs no search. An MCP tool marked `alwaysLoad` isn't deferred either. Tool search is on by default on supported models and platforms.